The Claude Security plugin for Claude Code has a menu, but it can be skipped. A user can type the job after the command:

```
/claude-security scan my branch at high
```

Asking in plain words also works, for example "run a Claude Security scan on the whole repo at medium". A scan asks once for confirmation of its time and token cost, unless the request already accepts that cost. As it runs, it reports each stage when the stage starts, and `/workflows` shows the detail.